Claude in Excel, the Excel side of the Claude add-in for Microsoft 365, is at its strongest on a request like this one: "Pull the actuals from the Q3 sheet, compare them to the Q3 plan in the same workbook, and write the variance commentary in column F next to each line item." The prompt names the inputs, the comparison and the place where the output should go.